Why would a call with a 120-second limit still be open an hour later, with no exception in the log? A vineyard's harvest planner checks on its agent with hand-written `httpx` code, and this morning it froze over a weak rural connection.

The setting measures something else. `httpx.Timeout(120)` in `httpx` and `timeout=(5, 60)` in `requests` give per-chunk read timeouts, which reset on every byte received. A response that trickles in never trips them, so a homemade loop polling Anthropic's Managed Agents events can block forever.

The preferred route in Python is the SDK call in place of raw HTTP:

```python
events = client.beta.sessions.events.list(session_id=session.id)
```

For a hard wall-clock deadline, the developer tracks `time.monotonic()` at the loop level and bails out explicitly, or wraps the work with `asyncio.wait_for()`.